An operations lead at a small logistics startup has a contractor whose engagement ended on Friday. She wants the person out of the company's organization, and she would like to do it from the offboarding script she already runs rather than by hand.

The Claude API has an endpoint for this, called Remove User. It removes a member from the organization, and it is called with the HTTP DELETE method on the path `/v1/organizations/users/{user_id}`:

```
DELETE /v1/organizations/users/{user_id}
```

Her script replaces `{user_id}` with the contractor's User ID and sends the request to `https://api.anthropic.com`. One exception applies: if the contractor were the organization's only member, Remove User would refuse with the error code `cannot_remove_last_member`, and she would need to add another member first.